A release engineer named Olu ships a Claude Code plugin with a background script that polls deployment status. The script needs the API token users entered at setup. He tried `${user_config.api_token}` in the command and got an error, then tried `$CLAUDE_PLUGIN_OPTION_API_TOKEN` inside the script and found nothing there.

His script runs as a monitor, a persistent background process declared under `experimental.monitors`. Claude Code offers no path for `userConfig` values to reach one. Monitor commands reject `${user_config.*}` because a shell would re-parse the substituted value, and monitor processes don't receive `CLAUDE_PLUGIN_OPTION_<KEY>` the way hooks do.

The command should therefore carry no option reference, and `poll-deploy.sh` has to obtain the token on its own:

```json
{
  "name": "deploy-status",
  "command": "\"${CLAUDE_PLUGIN_ROOT}\"/scripts/poll-deploy.sh",
  "description": "Deployment status changes"
}
```